A resumed session whose `total_cost_usd` reflected only the newest call, with none of the session's earlier spend, was the expected behavior on older Claude Code releases. Resuming through the Claude Agent SDK or through `claude -p` began the cost totals again from zero, which made each call's results specific to that call. Cost-tracking code for resumed sessions depends on which behavior is in effect, because results now include restored spend and summing them double-counts it. The zero-start behavior applied before Claude Code v2.1.277.